**Questions about options that seem missing or different in Claude's voice features**

**Why can't I select Claude Fable while talking?**
Claude Fable is not currently available in voice mode, the spoken conversation feature of the Claude apps. For the models your plan includes in voice mode, tap or click the model selector at any point in the conversation to switch.

**Why doesn't the selector list model generations?**
In voice mode you choose the model only, without naming a specific generation.

**Is my effort level the same as in text chat?**
Not necessarily. Voice mode can run at a different effort level from the one you picked for text. If the model selector shows effort while you're in voice mode, change it there.

**Where is voice mode in Claude Cowork?**
Claude Cowork has dictation, which converts speech to text, but no voice mode. The new Claude experience differs: voice mode works there in any conversation, even one in which Claude is busy with a task.

**Why is there no voice icon in my Claude Code session on my phone?**
Claude Code voice calls, in beta on Pro, Max, Ultra, and Team plans, start on Claude Mobile from a cloud session. If the sound wave icon is absent there, update the app. Tapping the X ends the call. In Claude Desktop or at claude.ai/code, the controls are "Talk to Claude" in the prompt box and "End call."

**Why didn't my Apple Watch ask about sharing my recording?**
The watch uses the voice-recording sharing choice from your iPhone. Under "Ask each time," it doesn't ask, so nothing gets shared, and any recording is typically deleted within two days.